**`sandbox.filesystem.allowRead is ignored` (Claude Code warning)**

Claude Code shows this warning in `/status` and in `claude doctor` when managed settings set `allowManagedReadPathsOnly`. With that lock on, the sandbox honors `allowRead` paths only from managed settings, and the entries in the file named by the warning have no effect. An example:

```text
sandbox.filesystem.allowRead is ignored — managed settings set allowManagedReadPathsOnly, so only allowRead paths from managed settings are honored. The 3 entries in /home/you/.claude/settings.json will NOT apply (see https://code.claude.com/docs/en/settings#sandbox-settings).
```